**A conversation about shortcuts: API keys on Claude Platform on AWS**

Ingrid wanted a quick script against Claude Platform on AWS, where Anthropic runs the Claude API and AWS supplies authentication. She asked her mentor, Dele, about the easiest way in.

**Ingrid:** Do I have to sign requests for a throwaway script?

**Dele:** No. There are two methods. The primary one is AWS IAM with Signature Version 4 request signing, called SigV4. The other is an API key, which serves simpler integration paths such as local development and scripts.

**Ingrid:** Then why do our services use SigV4?

**Dele:** It's the enterprise-native path. It integrates with the AWS IAM policies, roles and auditing that we already have.

**Ingrid:** If the script grows into a service, will I have to rewrite the requests?

**Dele:** The base URL and the request format are identical under both methods, so those parts stay put.

**Ingrid:** Good. I have a key from the standard Claude Console at platform.claude.com already.

**Dele:** That one is for first-party API access, and it doesn't work with the Claude Platform on AWS endpoint. These keys are managed in the AWS Console. Open **Claude Platform on AWS → API keys**, click **Generate a key**, and copy the value.

**Ingrid:** And a key lets me skip the IAM request?

**Dele:** It adds to it. Your principal, meaning your IAM identity, needs everything a SigV4 caller needs: `aws-external-anthropic:CreateInference` on the workspace, plus `sts:GetWebIdentityToken` and `sts:TagGetWebIdentityToken`. On top of that it needs `aws-external-anthropic:CallWithBearerToken`, the action granted to principals that should be allowed to use API key authentication.